**How long do you have to finish checking customers for ZDR?**

Until you make the offer, in most cases. On models covered by the check, a customer of your Claude-based product shouldn't be offered zero data retention (ZDR) while the eligibility steps are incomplete. If Anthropic named a later date for a particular model, work toward that date for that model instead, and note that you might have to accept the **Platform Zero Data Retention terms** sooner than that. This timing governs Claude Platform's end-customer eligibility steps.